**Cloud sandbox sessions and private MCP servers**

A session in Anthropic's cloud sandboxes for Claude Managed Agents (beta) can use private MCP servers by going through an MCP tunnel, the feature that controls how Anthropic reaches MCP servers in your network. Such a server might front a database or an internal API behind your firewall. Sessions on self-hosted environments can work with tunneled MCP servers or with public ones.